**I always tune `temperature` on my Claude calls, and sometimes `top_p` as well. I assume that's still fine on Claude Sonnet 5?**

No. Claude Sonnet 5 (`claude-sonnet-5`) rejects custom sampling settings. Three parameters are covered: `temperature`, `top_p`, and `top_k`. When a Claude API request sets any of them to a non-default value, the response is a 400 error, so the request fails instead of running with the value ignored. This is one of the behavior changes to handle when migrating from Claude Sonnet 4.6. Remove your tuned values before you change the model ID, and check shared helpers or config files that might add a sampling value to every request.